Key restoration is the remedy when the Plugins API returns `cmek_key_disabled` or `cmek_key_network_blocked` to a Claude Enterprise organization. Bringing the customer-managed encryption key back clears the `400` errors on uploads, archive downloads, served-version changes, and library marketplace deletes. It also ends the `null` values that the outage put in `display_name`, `description`, `manifest_version`, `release_notes`, and `components`, along with the `503` responses that these requests can return while the key is unavailable.